**Autoscaling is on in our cluster. I scaled the servers to zero to restore a backup of self-hosted Claude Managed Agents. Will a normal Helm deploy wake them up again?**

No. With autoscaling, the usual `helm upgrade` leaves stopped servers stopped, so you need the separate two-step procedure for autoscaled servers to start them.

For reference, the standard Kubernetes command at this stage of a restore deploys the server chart and nothing else. Run it from the top directory of the old release's archive:

```bash
helm upgrade cma-server kubernetes/server/chart --namespace cma-server -f cma-server-values.yaml --wait
```

Hold off on the sandbox chart, `kubernetes/chart`. The server comes up first without sandboxes so that you can correct the restored records.